**Q: My understanding is that Abo Fles hands different kinds of work to different Claude models, with Opus doing the actual building. Have I got that right?**

Yes, that matches how the plugin describes itself. The Claude marketplace listing for Abo Fles sums up its division of work as "Haiku reads, Sonnet checks, Opus builds". Reading goes to Haiku, checking goes to Sonnet, and building goes to Opus. The listing adds that each task ends with a receipt in real tokens and dollars, so the cost of the work is reported when the task finishes. The split fits the purpose that the listing gives for Abo Fles, which is to choose a model and effort for every subagent so that cheap jobs stop running on expensive settings.